A technical writer is adding a short guide to one of the projects in the anthropics/claude-quickstarts GitHub repository. Her draft snippet creates a connection object from the Anthropic SDK, and she is unsure what to call the variable, since it is only documentation and will never ship as source.

The repository's development guide, CLAUDE.md, answers this in its conventions for all quickstarts: instances of the Anthropic SDK client are named `client`. Documentation gets no exemption, because the rule covers source files and also code snippets in READMEs and guides. Her TypeScript example should therefore read:

```ts
const client = new Anthropic();
```

If she adds a Python version, it follows the same naming:

```python
client = Anthropic()
```